**Briefing: Anthropic's December 9, 2026 Claude Enterprise announcement**

Anthropic announced on December 9, 2026 that Claude Enterprise supports Microsoft Purview sensitivity labels (MIP). These labels are the classification a company already uses for its files and email, and the new support lets the company apply that same classification to how its employees use Claude.

The labels are used in three ways:

1. Labeled content can be blocked in the Microsoft 365 connector and in Claude for Microsoft 365.
2. Files uploaded to chats and projects can be checked in real time with inference hooks, which connect Claude to an organization's existing data security tools.
3. Labels on uploaded files can be seen retroactively in the Compliance API.

Two changes unrelated to labels came in the same announcement. The security center became generally available for Claude Enterprise customers. It compares an organization's Claude Enterprise settings with Anthropic's configuration best practices, and its users can see the status of each control, record attestations for controls Claude can't check, and download a PDF report. Separately, admins gained a view of their organization's connectors through the Admin API and Compliance API, showing how each connector is configured, who created it, and who last updated it. That view was in beta and excluded HIPAA-ready organizations.

Release status differed by feature on the announcement date. Label blocking was generally available for Claude Enterprise. File checks through inference hooks, label IDs in the Compliance API, and connector visibility were all in beta, with availability varying by organization.